A product owner receives two spreadsheets from her developers, one with accuracy scores and one with API spend, and has to match rows by hand to learn whether the cheaper agent setup also got worse.

The Python notebook in the Claude Cookbook guide "Cost Optimization on the Claude API" defines a helper that puts both in one view:

```python
def results_table(rows, *, numbered=False, ref="baseline"):
```

It returns an HTML table comparing agent configurations, with the columns config, trials (pass/n), mean pass, requests, $ / task, $ / 10k tasks and "vs baseline". A trial is one run of the eval, and pass/n shows correct tasks over total tasks. Quality and cost are read side by side on each row.

Changing `ref` renames the last column, and `numbered=True` adds a leading `#` column. The helper is defined in the notebook itself, so her developers would copy it from there.